A log-analysis assistant for a hosting company pulls large chunks of server logs through a tool. To save space, the developer shortens each old tool output to 500 characters once it is three turns old. Soon the Claude API stops accepting the model's earlier reasoning.

This is the preserved thinking prefix check at work. When a `thinking` block is replayed, the API verifies that the conversation before it is unchanged. Trimming or clearing `tool_result` content that was already sent is a history edit, diagnosed as pattern `tool_results_rewritten` with kind `blocks_modified`.

The fix is to bound each tool output before it is sent for the first time, so the stored bytes never need to change. If the app must prune on the client, it may do so only at a declared boundary, and the prune has to be a pure function of the growing history.